Ruby pattern matching can pull known fields out of Claude API objects, following the shape `obj => {prop: prop}`. For any field at all, including one that the Anthropic Ruby SDK doesn't recognize, square brackets with a symbol key (`obj[:prop]`) give access. Parameter objects and response objects alike have both abilities, since all of them inherit from `Anthropic::Internal::Type::BaseModel`.

```ruby
anthropic = Anthropic::Client.new
batch = anthropic.messages.batches.list(limit: 20).data[0]

batch => {id: id}
puts(id)
puts(batch[:id])
```